Cache read pricing in Claude prompt caching falls into three tiers, each a percentage of the model's base input price:

- **2.5%:** Claude Fable 5.2, Claude Mythos 5.2, Claude Fable 5.1, Claude Mythos 5.1
- **5%:** Claude Opus 5.6, Claude Opus 5.5, Claude Sonnet 5.6, Claude Sonnet 5.5
- **10%:** other models, among them Claude Opus 4.5

The right tier depends on the exact model version, so one ratio cannot be applied across the whole range of Claude models.